`/ralph-loop`, the command of the Ralph Loop plugin for Claude Code, initializes its loop by executing a setup script. Under the line "Execute the setup script to initialize the Ralph loop:", the command file `plugins/ralph-loop/commands/ralph-loop.md` holds a fenced block that opens with an exclamation mark:

````markdown
```!
"${CLAUDE_PLUGIN_ROOT}/scripts/setup-ralph-loop.sh" $ARGUMENTS
```
````

The script is `scripts/setup-ralph-loop.sh` under `${CLAUDE_PLUGIN_ROOT}`, and `$ARGUMENTS` hands it whatever the user typed after the command.